Before a PHP file can assemble a Claude Managed Agents toolset with the `auto` permission policy and both web tools off, it needs five imports. Instances come from static `::with()` calls, as shown here for SDK 1.0.0 or later:

```php
BetaManagedAgentsAgentToolset20260401Params::with(
    defaultConfig: BetaManagedAgentsAgentToolsetDefaultConfigParams::with(
        permissionPolicy: BetaManagedAgentsAutoPolicy::with(),
    ),
    configs: [
        BetaManagedAgentsWebFetchToolConfigParams::with(enabled: false),
        BetaManagedAgentsWebSearchToolConfigParams::with(enabled: false),
    ],
)
```

All five classes in that expression, from the outer toolset class to the two web tool classes, live in one namespace: `Anthropic\Beta\Agents`.